**What does the roll-forward skill in Anthropic's financial-services repo do?**

The roll-forward skill is part of the month-end-closer agent plugin in Anthropic's GitHub repository anthropics/financial-services. It builds a roll-forward schedule for a balance-sheet account, meaning a table that explains how the account moved over a period. The skill's own description states the logic as "beginning balance plus activity less reversals equals ending balance, with each component tied to GL." GL stands for general ledger, so every component of the schedule has to be traceable to the books. The repository's README notes that its agents draft work product for review by a qualified professional and do not post to a ledger.